Create Skill Version is the operation in the Claude platform's beta Skills API that makes a new version of a skill. It uses the HTTP method POST, and its path contains one placeholder, `{skill_id}`, which identifies the skill that receives the new version. The path ends at `versions`, with no `{version}` segment after it.

```
POST /v1/skills/{skill_id}/versions
```